`CLAUDE_CODE_MAX_CONCURRENT_SUBAGENTS` is the Claude Code environment variable that overrides the cap on subagents running at the same time. Version 2.1.217, released July 21, 2026, added the cap with a default of 20. Its purpose was to keep a single message from fanning out into an unbounded number of background agents.